**Three Claude Tag messages with one retry pattern**

Wait for Claude to try again by itself, or mention it in the Slack thread to get the retry earlier: this one response covers three related Claude Tag notices, provided the notice promises an automatic retry. Server trouble produces "I hit repeated API server errors". The other two, which follow the identical pattern, open with "Claude is over capacity right now" and "I hit API rate limits".